Why did two customers' allergy notes get merged? The developer of a catering-order agent wants to see the reasoning behind a memory reorganization, and comparing before-and-after exports by hand tells him little.

The reorganization is a dream, a Claude Managed Agents job in research preview that consolidates a memory store using past transcripts. Its pipeline runs inside a session of its own. The `session_id` field is `null` in the create response; once the status is `running`, it identifies that underlying session. Streaming the session's events shows, live, what the dream is reading and writing.

Missing the live view isn't a loss. When the dream reaches a terminal state (`completed`, `failed` or `canceled`), the session is archived, not deleted, so its transcript can still be read. The field is spelled `sessionId` in Java, `sessionID` in PHP and `SessionID` in C# and Go.